Devin, an accountant, once signed in to his employer's organization in Claude Desktop on his home computer. His personal account now shows "This account is not approved by your enterprise admin". The employer wants to keep its restriction for everyone else and free only this machine.

The cause is the **Block other accounts after a member signs in** switch in the Enterprise Admin Console, which also applies on personal devices. The block can be removed from a single device without changing the switch. Devin does three things in order:

1. Sign out of the employer's organization.
2. Quit Claude Desktop.
3. Delete the `saved-org-lock.json` file from Claude Desktop's application data directory.

The removal isn't permanent. If a user signs in to the employer's organization on that computer while the switch is on, the block returns.